Sprint planning at a company selling board-game rules assistants stalled on one ticket, titled "Connect our Azure subscription to Anthropic." Nobody could estimate it, because nobody knew what the work involved or whether it needed a custom script.

The job is linking a cloud account in Anthropic's Verification Portal, and it has three parts:

1. **Identify the account.** The admin enters which cloud account to link.
2. **Grant verification access.** Someone runs the setup that the portal shows for that cloud.
3. **Verify.** The portal checks the access that was granted.

That outline applies to an AWS account, a Google Cloud project, or an Azure subscription. One warning belongs on the ticket: until verification succeeds, the attempt is saved only in the browser where it was started, so other admins see the account as not linked.